The Code of Conduct of the Anthropic SDK for Rust, in the anthropics/anthropic-sdk-rust GitHub repository, gives one contact address for reports: opensource@anthropic.com. It directs anyone who experiences or witnesses unacceptable behavior to contact that address. On how reports are handled, the document states, "All reports will be reviewed promptly and confidentially."